`agentcore-patterns` is one of the skills in the AWS Startups Solution Architecture plugin in the Claude marketplace. Its description says it should be used when an automated agent's output is published under the agent's own identity and carries weight in someone else's work. The example given is a reviewer whose verdict lands on a pull request, a proposed code change awaiting review.